# Design note: rolling out and rolling back a Claude desktop extension allowlist

**Context.** An organization on a Claude Team or Enterprise plan wants members to install only its in-house desktop extension, which looks up orders in an internal database. Desktop extensions are local MCP servers installed in Claude Desktop, and the allowlist limits members to the extensions an administrator has listed.

**Approach.** Upload the extension, put it on the allowlist, and then enable the allowlist. Members install the extension from the directory afterward. The list comes before the toggle so that members keep the extensions they need.

**Rollout**

1. Upload the order lookup extension in **Organization settings > Connectors**.
2. On that page, locate **Allowed extensions**. Its heading is **Desktop extension allowlist**, or **Claude Desktop** on some Enterprise plans.
3. Select **Add desktop extensions**, choose an extension, and select **Add to your team**. Uploaded extensions are added this way like any other. If more extensions are to be allowed, repeat the step for each.
4. Have an Owner, or on Enterprise plans a member whose custom role has **Owner access**, turn on **Limit the desktop extensions that your team can install on their desktop.** The confirmation is **Allowlist enabled.**

**Rollback**

Two choices can be undone separately in **Organization settings > Connectors**:

- *One entry.* Open the three-dot menu on the extension's row and select **Remove from allowlist**. For the uploaded order lookup extension, **See details** has to be selected first.
- *The whole restriction.* Switch off the **Limit the desktop extensions that your team can install on their desktop.** toggle, which lets members install any extension again.

**Known limit.** The allowlist shouldn't be relied on alone to control what runs on a computer.